`hmmer` and `foldseek` are two toolkit skills in Claude Science, Anthropic's research app, that look for homologs in different ways. `hmmer` runs profile and sequence searches (phmmer, hmmscan, hmmsearch, jackhmmer) against Pfam, UniProtKB, and Reference Proteomes, for domain identification and remote homology. `foldseek` searches by 3D structure rather than sequence, covering AlphaFold DB, PDB100, ESMAtlas, and CATH, in order to find structural homologs that a sequence search would miss.